Project instructions in Claude suit four kinds of need. They can supply context that is specific to the project, set guidelines for a particular workflow, establish requirements for a specific set of tasks, and define roles or perspectives that Claude should adopt within the project. Whichever use is chosen, the instructions apply only to chats inside that project.